**Lab exercise: watch `processed_at` on events you send to a Claude Managed Agents session**

This exercise uses the Python SDK and the Console session viewer, which is open to Developers and Admins only. The field under study is `processed_at`, the ISO 8601 timestamp that every persisted event carries along with `id` and `type`. It is set when the event finishes processing.

**Step 1.** With an agent whose primary model supports `system.message` (Claude Opus 4.8 does, Claude Sonnet 5 does not), send this event while the session is working through earlier events:

```python
client.beta.sessions.events.send(
    session.id,
    events=[
        {
            "type": "system.message",
            "content": [
                {"type": "text", "text": "The user's current timezone is America/New_York."},
            ],
        },
    ],
)
```

**Step 2.** Predict the timestamp. A sent event has `processed_at` equal to `null` for as long as it waits in the queue behind earlier events, and it gains a value once processing finishes.

**Step 3.** Predict again for a `user.custom_tool_result`, the event that answers a custom tool call. This type is one of three exceptions, with `user.define_outcome` and `user.tool_result`. All three are processed on receipt, so the echoed copy arrives with its timestamp filled in.

**Step 4.** Compare your predictions with the raw events. In the Console sidebar choose Managed Agents, then Sessions, open the session, and select the Events tab of the Inspector side panel. The tab lists raw events in server order and shows the JSON of each one, so you can read the field directly.

**Step 5.** Look at the Deltas view in that tab. It covers messages that streamed while the page was open, so open the page before the agent starts replying.